Two teams at a veterinary clinic group typed the wrong hostname during installation, and Claude's calls to the appointment scheduler never arrive. One team wants to copy the other's repair notes line for line.

Copying is safe only if both installs get their server certificate the same way. Each runs a Claude Enterprise MCP tunnel, whose setup component stores the tunnel domain and ID at its first run and can't check the domain. Deploying the corrected value has two procedures: one for an install with its own server certificate, where setup doesn't run, and one for a certificate that setup issues, where the stored domain is removed and setup runs again. Each team follows only the procedure for its certificate type, then tests the tunnel with a tool call. For a research preview tunnel in claude.ai, these procedures apply only on release 3.0.0 or later.